# An async tool call as a state machine

Modeling a call as a small state machine clarifies async tools, the stable Claude Messages API feature for answering a slow tool call now and finishing it later. Transitions are driven by `tool_result` blocks, each of which has two properties: timing (the first result, in the `user` message right after the call, or a late result, sent afterward) and effect (a running result, which has `status: "running"`, or a final result, which doesn't).

| State | Event | Next state |
| --- | --- | --- |
| Called | First result is running | Running (the call is now async) |
| Called | First result is final | Ended |
| Running | Late running result | Running |
| Running | Claude calls the wait tool | Running |
| Running | Claude ends its turn | Running |
| Running | Final result appears in `messages` | Ended |

Only one event leaves the Running state. Claude may finish its turn to answer the user, or call the wait tool (an application-declared tool for pausing until a result arrives), and the slow call is unaffected until the application delivers its outcome in a later message.

These rules apply on the models that support async tools:

- Opus: `claude-opus-5-6`, `claude-opus-5-5`, `claude-opus-5`, `claude-opus-4-8`
- Sonnet: `claude-sonnet-5-6`, `claude-sonnet-5-5`, `claude-sonnet-5`
- Haiku: `claude-haiku-5-5`
- Fable: `claude-fable-5-2`, `claude-fable-5-1`, `claude-fable-5`
- Mythos: `claude-mythos-5-2`, `claude-mythos-5-1`, `claude-mythos-5`

Which of them can be used depends on the platform.